**What kinds of Unreal projects does the Zoom plugin for Claude have in mind?**

The partner-built Zoom plugin, kept in Anthropic's knowledge-work-plugins GitHub repository, includes a skill for using the Zoom Meeting SDK from Unreal, and that skill outlines three high-level scenarios. The first is a virtual event experience, in which Unreal draws a branded environment around the meeting. The second is industrial remote collaboration, in which engineers enter a meeting from an Unreal simulation app. The third is a training/education simulation, in which learners join through an Unreal experience. The Zoom plugin as a whole is meant to help Claude plan, build and debug Zoom integrations.